A release coordinator is concerned that one unanswered design question could hold up a whole batch of files in a language port. Anthropic's Claude Code Migration Kit avoids this in its gap inventory, the table that implementers grep for translation answers. A row whose answer remains contested after review is marked UNKNOWN, yet it still gets a deterministic translation. That translation has two parts: the most conservative representation the target language offers, and a greppable TODO marker. An implementer who hits such a row ports it mechanically and carries on. The open question is not lost, because it survives as a searchable artifact rather than a stalled batch. The coordinator's team can later grep for the markers to find the places still awaiting a decision.